`{"type": "image", "source": {"type": "file", "file_id": image_file.id}}` is the content block that brings a Claude Files API image into a Messages API request. It sits in the user message's `content` list next to a text block holding the question, and the Python SDK sends both with `client.messages.create`. Uploading is free, but the image content is billed as input tokens when a message uses it. No beta header is required with SDK 0.124.0 or later.

```python
import anthropic

client = anthropic.Anthropic()

image_file = client.files.upload(
    file=("photo.png", open("photo.png", "rb"), "image/png"),
)

response = client.messages.create(
    model="claude-opus-5-6",
    max_tokens=16000,
    messages=[{
        "role": "user",
        "content": [
            {"type": "text", "text": "What's in this image?"},
            {"type": "image", "source": {"type": "file", "file_id": image_file.id}},
        ],
    }],
)
```